**Q: I'm new to this. In Anthropic's "Ship Your First Managed Agent" workshop, how would the agent discover which metric names are available if it guesses one wrong?**

The wrong guess itself produces the answer. The `incident-triage-runbook` skill in the anthropics/cwc-workshops repository notes that `get_metrics`, the workshop's metrics tool, lists the names that do exist when it is asked for a name that doesn't. The runbook's sentence is: "Ask `get_metrics` for a name that doesn't exist and it lists the ones that do."

The runbook also mentions three metric names directly in its triage steps. It uses `p99_latency_ms` and `error_rate` when comparing deploy times with the paged service's behavior, and `db_pool_utilization` when no deploy lines up with the incident.